The invention-intake skill in Anthropic's ip-legal plugin (claude-for-legal repository) lists four low-detectability flags (🔴), where a competitor's infringement would be hard to see. They are a server-side algorithm with no observable output pattern, an internal manufacturing process, a data-pipeline or analytics methodology run inside a competitor's infrastructure, and an ML model's training data composition or training technique. The skill flags these for the patent-vs-trade-secret decision and routes them to whoever owns trade-secret classification in the practice profile, the plugin's record of the user's IP practice.